A freelance illustrator named Tomás has been dating someone whose first language differs from his. They get by, but both want to talk more easily and gradually pick up each other's native tongue. He wonders whether one person, working alone, has ever used an AI model to build something for exactly this.

One example was presented at Code w/ Claude 2026 Tokyo. The session "Code for loved ones: Building customized software to bypass language barriers with my girlfriend," given by Siyuan Yan (Matt) of Kyushu University, covered how a solo builder used Claude to create an app for himself and his girlfriend. The app had two purposes: letting the couple get around the language barrier between them, and helping each of them learn the other's language. Those two goals match what Tomás is hoping to do.